Every wait call in a podcast-transcription bot comes back as `Error: Tool 'wait' not found`. The developer wanted Claude Opus 5.6 (`claude-opus-5-6`) to keep drafting show notes while a long episode is transcribed, so he declared the wait tool and left the Python SDK's tool runner in charge.

The feature he wants is async tools on the Claude Messages API (Claude Opus 4.8 and newer), and the SDK's tool runner doesn't support it. The runner answers a wait call with its unknown-tool error, and a tool function can't return a running result, the `tool_result` with `status: "running"` that leaves a call open. He has to write the tool loop himself and call the Messages API directly. His loop answers the slow call at once, answers wait calls, and sends the transcript later.

```json
{ "type": "tool_result", "tool_use_id": "toolu_01", "content": "Transcription started.", "status": "running" }
```